Bucket unavailability in Enterprise Frontier Safeguards (EFS, in beta) on Claude Models on Google Cloud (Google managed) has one consequence for traffic and another for data. Traffic: once a grace period of up to 24 hours ends, requests to EFS-covered models from end customers who use that bucket are refused. Data: any record that can't be written within 72 hours is lost. The platform should restore access to the Cloud Storage bucket and inform its Anthropic account team right away.